The certificates' Secret and the CA's Secret are separate objects in a Claude Enterprise MCP tunnel stack that runs on Argo CD with your own certificate authority (CA). The first is created by the stack's setup component, holds the certificates, and carries the name of the Argo CD Application. The second belongs to your CA and needs care in where you define it: keep it out of the Application's manifests. Inside them, it could be removed by a prune or a cascading delete.